A successful `tools/list` call against the Zoom Whiteboard MCP gateway completes protocol discovery, but it does not settle whether the Whiteboard read tools will execute. The Zoom plugin, a partner-built Claude plugin in anthropics/knowledge-work-plugins, says that read-tool execution has to be validated on its own for each app. The authentication model that this caution concerns is Server-to-Server (S2S) OAuth, which is able to get to the gateway and finish discovery.